**Create and update tools in the Jobber plugin**

The Jobber plugin for Claude, which brings Jobber account context into Claude, lists create and update tools for three record types: clients, properties, and requests. Each type has one tool of each kind on the Claude marketplace page, which gives six names in total:

```
create_client
create_property
create_request
update_client
update_property
update_request
```

These six are part of the 20 tools that the plugin's listing shows.